**I'm building an agent with Anthropic's SDK and want my rules checked whenever it uses a tool, not just once at the start. What in the SDK handles that?**

The Claude Agent SDK's hooks and permission layers handle it. According to "Claude on Google Cloud: Monitoring and Securing Agents at Scale," an on-demand webinar from Anthropic and Google Cloud, these two mechanisms let developers enforce policy on every tool call that an agent makes. The session treats applying guardrails at every tool call as one of its main subjects for production agents, alongside building agents with the SDK and sending traces and audit events into Google Cloud Observability.